**One client wants terms that differ from our house positions. Am I right that this goes in the matter's own file in the ai-governance-legal plugin rather than the practice playbook?**

Yes. The `matter.md` template in the matter-workspace skill (Anthropic's claude-for-legal repository) has a "Matter-specific overrides" section for exactly this. It records any deviation from the practice-level playbook that applies to that matter and only that matter. The template offers three sample entries, covering a limitation-of-liability (LoL) cap, tone and governing law:

- "LoL cap: client requires 24 months, not house standard 12."
- "Tone: relationship-preserving — counterparty is a strategic partner."
- "Governing law: must be English law, not Delaware."